When is it time to move added hosts and take down the old install of an MCP tunnel in Claude Enterprise, now that an install with the new certificate option is running? Only after the new install has proved itself. Until then, hold off on both tasks. The result to wait for is a pass by the second install on the tool call test of the setup page.